# Pull Request Description: Automate `ant apply` on `main`

**What this adds.** A workflow at `.github/workflows/ant-apply.yml` that syncs our Claude API agents and skills with the files in this repository, using `ant apply` from the `ant` CLI (the command needs version 1.30.0 or later).

**Scope.** The recommended CI arrangement has two halves: `ant apply --dry-run .` on pull requests, so that reviewers see the plan, and `ant apply --yes .` on the default branch after merge. This change delivers the second half only, applying on every push to `main`. The pull request plan will be a follow-up.

**CLI version.** The job runs on `ubuntu-latest` and installs a fixed release:

```bash
VERSION=2.24.0
curl -fsSL "https://github.com/anthropics/anthropic-cli/releases/download/v${VERSION}/ant_${VERSION}_linux_amd64.tar.gz" \
  | sudo tar -xz -C /usr/local/bin ant
```

The archive is the `linux_amd64` build, and `tar` extracts the `ant` binary into `/usr/local/bin`.

**Already done on my machine.** I ran the first `ant apply` locally from the repository root, and `claude-lock.json` is part of this pull request. That file is the lockfile that records each resource's ID along with the organization and workspace. It has to be committed before the workflow is switched on, because the workflow's final step commits changes only to a lockfile that Git already tracks.

**Already done for authentication.** The job uses Workload Identity Federation instead of a stored API key. I enabled the federation rule for a single workspace, the one recorded in `claude-lock.json`. With one workspace on the rule, the token exchange needs no workspace ID, which is why the `env` block doesn't contain one.

**Please check.** The apply step ends in `.`, the project directory, and the lockfile's workspace is the one we intend to deploy to.